**Designing a database schema for Compliance API local sessions. What does the list return, and which columns must be nullable?**

`GET /v1/compliance/apps/sessions/local` (Claude Enterprise, sessions on users' machines) returns a `data` array and a `next_page` token. One item looks like this:

```json
{
  "type": "compliance_local_session",
  "id": "clls_01HyLqMnOpQrStUvWxYzAbCd",
  "organization_uuid": "9a1e0000-0000-0000-0000-000000000000",
  "workspace_id": null,
  "user": {
    "id": "user_01HqRsTuVwXyZaBcDeFgHiJk",
    "email_address": null
  },
  "product_surface": "claude_code",
  "created_at": "2026-07-08T09:15:43Z",
  "updated_at": "2026-07-08T09:52:10Z",
  "tags": {}
}
```

Allow nulls in two columns. `workspace_id` is `null` when the session had no associated workspace. `user.email_address` is `null` when the account was deleted or the user no longer belongs to an organization your key can read. `user.id` is always set. `tags` is an object and can be empty.